**We pull everything through a private registry. After running the MCP tunnel cosign script, how do I know the release is safe to copy over?**

Count the lines that say `Verified`. The cosign verification script for a Claude Enterprise MCP tunnel release prints one such line for each artifact that passes both its signature and provenance checks: the Helm chart, `tunnel-gateway` and `tunnel-client`.

Three lines mean you can deploy by those exact digests, and in your setup that's when you copy the release to your private registry. Any count below three means the release must not be deployed. Look up the fix under the troubleshooting topic "Verification fails" instead, and leave your files unchanged, because no file should change until the release passes.